# Token counts in Claude API traces belong to the request

Token counts are part of what OpenTelemetry spans from the Claude API and the Anthropic SDK report, even in the default Metadata only content mode. A span is one step in a trace, and a single request produces several of them. The request's token usage is written on more than one of those spans, so the same tokens show up repeatedly. Any total of usage has to count each token once, which rules out summing the token counts of every span in the trace.